**Q: On-Call Kit, failing tests: where do past causes live?**

They live in `lessons.md`. Under its Known causes heading, the example triage reference `test-failures.md` in Anthropic's On-Call Kit (`anthropics/oncall-kit`) says to check `lessons.md` for entries tagged `#test-failures` before theorizing about a new failure. The grounds it gives are that "the same three causes account for most repeats". That heading points to the tagged entries and does not list the causes itself. The figure of three belongs to the file's fictional example content, which each team is meant to replace, so it is not a measurement of real incidents.